**`seat_tier` came back null inside `current_mappings`. Bad data?**

No, null has a defined meaning there. In the Compliance API's `org_sso_seat_tier_mappings_updated` activity, returned by `GET /v1/compliance/activities`, `current_mappings` lists the identity provider group to seat tier mappings after an SSO mapping update. Every entry has an `idp_group_name` string, which names the identity provider group, and an optional `seat_tier`, the tier that members of that group are assigned. A null `seat_tier` indicates a mapping that assigns no seat. An entry like this one says that the mapping for a group named Contractors gives its members no seat:

```json
{ "idp_group_name": "Contractors", "seat_tier": null }
```